An agent without `bash` can still supply the current date to the workers in its run. In Claude Managed Agents (beta), the agents of a dynamic workflow run have no knowledge of the day or hour, which affects tasks such as sorting invoices into due and overdue. The system prompt can direct that the time be taken inside the workflow and given, with the date, to each agent. This relies on the workflow's present ability to read a UTC clock, something the API does not guarantee.